**Q: Zoom Video SDK on Windows, C++. If audio isn't connected at join, where do I start it?**

In the delegate's `onSessionJoin()` callback. The Zoom plugin's "UI Integration Guide for Zoom Video SDK Windows" (Anthropic's knowledge-work-plugins repository) shows this in `CustomZoomDelegate`, the class that implements the SDK's callbacks. With `sessionContext.audioOption.connect` set to `false` for the join, the callback first checks that `m_pManager` is non-null, then fetches an `IZoomVideoSDKAudioHelper*` through `m_pManager->GetSDK()->getAudioHelper()` and calls `startAudio()` on it. By then the session has been joined, so connecting audio is safe.

```cpp
void CustomZoomDelegate::onSessionJoin() {
    if (m_pManager) {
        // Now safe to connect audio
        IZoomVideoSDKAudioHelper* audioHelper = m_pManager->GetSDK()->getAudioHelper();
        audioHelper->startAudio();
    }
}
```